**Some tile responses come back `immutable` and others `no-store`, from the same endpoint. Is the server inconsistent?**

That split is deliberate. The Access Transparency transparency log, a beta part of the Compliance API, picks between two `Cache-Control` values. A tile is a block of Merkle hashes, and an entry bundle is a block of leaf bytes. Once either one is full, its content is fixed for good, so it is sent with `private, max-age=604800, immutable`. A partial tile gets `private, no-store`, which explains the mix you saw. The same `no-store` value goes on checkpoints, proofs, keys and errors. Both values include `private`, so even the immutable responses belong only in the requesting client's own cache, never in a shared one.